Wen, a cautious database administrator, creates new accounts with as few rights as possible. She made one for the platform team's Claude Code sign-in server, and the team reports that the server quits at boot with a Postgres permission error.

When Claude apps gateway exits at boot this way, its database role lacks DDL rights on its schema. DDL rights are the permissions to create and change database objects such as tables. Wen resolves it by granting the role `CREATE` on the gateway's schema.

She also reads the exact wording of the error, because one variant needs a second step. If Postgres says `must be owner of table`, she grants `CREATE` and also makes the role the owner of the gateway's tables. After that, the team starts the gateway again.